"Build an evergreen estate map," the second project in Michael Moore's Anthropic article "Seven security projects for defenders to start now" (December 18, 2026), begins with a check of the existing asset inventory. The first step is to pick 10 hosts, services or cloud accounts from last week's alerts and look each one up. The team then counts how many are listed, have a current owner, describe the asset's function and show what they connect to.